**Putting Claude Code policy in the Windows registry**

On Windows, an organization's Claude Code policy can live in the registry as JSON text inside a single value, whose type is either `REG_SZ` or `REG_EXPAND_SZ`. A policy such as this one goes in as the value's data:

```json
{
  "allowManagedPermissionRulesOnly": true
}
```

The value is named `Settings`. It belongs under `HKLM\SOFTWARE\Policies\ClaudeCode` for MDM or OS-level policy, or under `HKCU\SOFTWARE\Policies\ClaudeCode` for the HKCU registry mechanism.